A hobby astronomy app has no scraper and no sandbox, and its Go developer would like to build neither. Users still expect Claude to look up news about an approaching comet and to calculate good viewing times.

Two Anthropic-defined tools cover this: web search and code execution. Both are server-executed, so the app does not carry out their calls locally, as it would have to for the client-executed bash and text editor tools. In the Anthropic Go SDK each is an empty struct inside a `ToolUnionParam`:

```go
Tools: []anthropic.ToolUnionParam{
    {OfWebSearchTool20260318: &anthropic.WebSearchTool20260318Param{}},
    {OfCodeExecutionTool20260120: &anthropic.CodeExecutionTool20260120Param{}},
},
```

A server-side tool can hit its iteration limit, in which case the response stops with `anthropic.StopReasonPauseTurn`. The app then appends `resp.ToParam()` to the messages and re-sends. Once a response has a container, its ID goes on every later request.